# Code review: a Windows Claude Desktop policy for Cowork (local mode)

An administrator submitted this registry policy for Windows computers that run local Cowork sessions in Claude Desktop under the HIPAA configuration. The organization also deploys Claude Code managed settings and relies on them for Cowork.

```reg
Windows Registry Editor Version 5.00

[HKEY_LOCAL_MACHINE\SOFTWARE\Policies\Claude]
"forceLoginOrgUUID"="xxxxxxxx-xxxx-xxxx-xxxx-xxxxxxxxxxxx"
"disabledBuiltinTools"="[\"WebSearch\"]"
"requireCoworkFullVmSandbox"="true"
```

**`forceLoginOrgUUID`: keep it.** The author asked whether the copy in Claude Code's managed settings makes this line redundant. It doesn't. Cowork tasks skip Claude Code's `forceLoginMethod` and `forceLoginOrgUUID` checks because Claude Desktop signs them in, so the Claude Desktop policy is where the key belongs for Cowork.

**`disabledBuiltinTools`: correct as written.** The list is written as a string with escaped quotes. After a restart of Claude Desktop, Claude can't search the web in Cowork tasks or Code tab sessions on that computer. Preserve the escaping, since a value that can't be read as a list makes Claude Desktop turn off all built-in tools.

**`requireCoworkFullVmSandbox`: remove it.** Set to `true`, it makes Claude Code run inside Cowork's virtual machine, where the computer's managed settings aren't read. Every Claude Code managed setting other than `cleanupPeriodDays` would stop applying to Cowork.

**Proposed addition of `cleanupPeriodDays`: declined for this file.** The key sets how many days pass before Claude Desktop deletes inactive Cowork tasks when the HIPAA configuration is applied. Claude Desktop reads it, not the task, yet it is a Claude Code managed setting and not a Claude Desktop policy key. Deliver it through Claude Code's managed settings, which holds true for Cowork-only organizations as well.